**I route Managed Agents events by splitting the type on the dot, and I later rebuild conversations from the events list. Anything that breaks those two assumptions?**

Two event types do, and they arrive only if a connection opts into live previews (incremental assistant text). Claude Managed Agents names its events `{domain}.{action}`, as in `agent.message` or `session.status_idle`. The single exception is the preview pair `event_start` and `event_delta`, which have no dot, so your router needs a separate branch for them.

Your rebuild step won't meet them at all. They are stream-only: they exist on the live SSE connection and never show up in `GET /v1/sessions/{id}/events`. For reconstructing a conversation, rely on the buffered `agent.message` events, which hold the authoritative text.